**Destroying a protected resource with the Anthropic Terraform provider**

*Resource has deletion protection on. Need to replace it. One apply or two?*

More than one. With the Anthropic Terraform provider, turning off protection has to be applied separately from the destroy or replacement. Start by setting this on the resource, and apply it with no other change:

```hcl
deletion_protection = false
```

Once that apply is done, destroy or replace the resource. If you destroyed it, you're finished. If you replaced it, turn protection back on and run a further apply:

```hcl
deletion_protection = true
```

That makes two applies for a destroy (unprotect, then destroy) and three for a replacement (unprotect, replace, then protect again).